After a hostname change in its identity infrastructure, a travel itinerary builder can still get tokens from SPIRE, yet every attempt to trade one for Claude API access is refused. The engineer on call needs a first thing to check.

The leading SPIRE-side cause of a failed Workload Identity Federation exchange is a mismatch between two values: the `jwt_issuer` setting on SPIRE Server and the URL registered with Anthropic as the federation issuer. SPIRE puts `jwt_issuer` into the `iss` claim of each JWT-SVID, the workload's signed identity token, and that claim should be the registered URL.

Suppose the issuer is registered like this:

```json
{
  "name": "spire-prod",
  "issuer_url": "https://oidc-discovery.prod.example.com",
  "jwks": { "type": "discovery" }
}
```

Then `jwt_issuer` should be `https://oidc-discovery.prod.example.com` as well. He decodes a freshly fetched token, reads `iss`, and corrects whichever side is out of date.